**We set `sandbox.failIfUnavailable`. I assume that means Claude Code on the web won't start, since there's no sandbox there?**

That assumption no longer holds. Since Claude Code 2.1.325, three kinds of hosted session start despite `sandbox.failIfUnavailable`: Claude Code on the web, cloud scheduled tasks, and Cowork cloud sessions. The changelog's stated reason is that the hosted container has no command sandbox. So you are right that the sandbox is absent there, but these sessions go ahead and start anyway.